**Two cleanup actions that are permanent**

Housekeeping on an app in Claude Platform's Linked billing beta includes two steps you cannot take back. The first revokes all OAuth tokens running in a workspace, and you should avoid it from the moment a customer is linked: archiving the app's default workspace. The second applies only if the **Permissions** tab lists a deprecated scope alongside the others: deleting `org:billing_attribution`.